When several sessions share one agent in Claude Managed Agents (beta), a developer can change settings for a new session without disturbing the rest. The stored agent isn't edited and its version history gains no entry, because the change belongs only to the session being created. Passing `agent` as an object of type `agent_with_overrides` gives this isolation.